A site reliability engineer finds her dashboards crowded with exported telemetry from the Claude Desktop app. She has been filtering it on the collector side and would rather set the level of detail at the app itself.

The managed key `otlpDesktopLogLevel` sets the desktop telemetry export level. Claude Desktop v1.9255.0 (2026-05-26) added it as an enum with five values: `off`, `error`, `warn`, `info` and `debug`. With MDM, the plist or registry method of deployment, she uses the key under that name. With a local file or bootstrap remote configuration, she writes `otlp.desktopLogLevel` in JSON:

```json
{
  "otlp": {
    "desktopLogLevel": "warn"
  }
}
```

She can switch the value to `debug` while she investigates a fault, or to `off` to turn this export off. The key needs v1.9255.0 or a later release.